**Triage card: three surprises after upgrading the `anthropic` Python package**

Use this card when an application built on the Anthropic Python SDK behaves unexpectedly after an upgrade. Begin by asking the running process which release it loaded. The attribute `anthropic.__version__` contains the SDK version in use at runtime:

```python
import anthropic

print(anthropic.__version__)
```

With that number in hand, find the matching row.

| What you see | Probable explanation | Next step |
| --- | --- | --- |
| You installed the latest release, and a feature you expected is absent. | The Python environment is likely still loading an older copy of the package. | Compare the printed version with the one you meant to install. |
| A type checker rejects code after a minor upgrade, while the program still runs correctly. | Minor releases may make incompatible changes to static types if runtime behavior is not broken. | Update your annotations to match the new types. |
| Code that reaches into an undocumented part of the library fails after a minor upgrade. | Internals that are technically public, but not intended or documented for outside use, may change without a major release. | Rewrite the code against the documented interface. |

The first row describes a problem in your environment, and the printed version is what exposes it. The second and third rows describe changes that the SDK's versioning policy permits. The package generally keeps to SemVer (semantic versioning), yet it lists both among the backward-incompatible changes that can ship under a minor version number. Being able to import a name from `anthropic` does not show that the name is meant for external use.